**Reading the whole message another session sent**

Claude Code normally shows an incoming cross-session message as a one-line preview, and three routes lead to the rest. To skip previews altogether, launch the session with `--verbose`. To open one where it sits, use fullscreen rendering and click the shortened line. To browse it in the transcript viewer, press `Ctrl+O`. A message that hasn't reached Claude because Claude is still busy is visible too: on v2.1.309 or later, scroll to the transcript's end and look under `Waiting to be delivered`.